The telemetry unit in Claude Code managed settings is a group of `env` variables that travel together instead of merging one by one across managed sources. It covers the `OTEL_EXPORTER_OTLP_*` exporter keys, the `OTEL_LOG_*` content-capture toggles, `OTEL_LOGS_EXPORTER`, and the beta tracing variables `ENABLE_BETA_TRACING_DETAILED` and `BETA_TRACING_ENDPOINT`. The whole group follows the highest managed source that sets any of them, with server-managed settings ranking above endpoint-managed ones from MDM or a file. As a result, one source's exporter endpoint can never pair with another source's credentials.